A newsroom's social committee wants its Slack channel to stay humans-only. Owen, the workspace administrator, plans to switch Claude off there and then wipe the channel from Claude's records so that it never comes back.

The second step would undo the first. The Claude API's beta Remove Slack Channel endpoint for Claude Tag (`DELETE /v1/organizations/claude_tag/slack_channels/{id}`) is not a way to keep Claude out. It requires that `enabled` not resolve to `true`, but the removal then deletes the channel's own `enabled: false` along with its other settings. After that the channel inherits again, and Claude's next use of it can set it up anew with a new identifier. Owen should skip the removal, which leaves the channel's own `enabled: false` in place. The endpoint suits deleting a channel's stored data, which is permanent.